Anthropic's Warp case study describes the problems that teams found when they tried to deploy autonomous coding agents into production. The terminal was the natural home for local development work, but it wasn't built for it. Running agents in the cloud meant stitching together complex infrastructure: environments for agents to run, visibility into agent actions, tools to steer agents, and ways to continue work locally.